**Decision guide: where to create user profiles, and whether a link comes first**

A user profile gives an end customer an ID that your requests to Claude carry for attribution. Start from the platform that serves your requests.

**Claude Platform on AWS or Claude Models on Google Cloud (Anthropic managed)?** Create the profiles in your organization on that platform and you have nothing to link. On the Anthropic-managed Google Cloud offering, plan for Google Cloud credentials, because an API key is not the way to authenticate. Use either the newest version of that platform's SDK client or the organization-level base URL.

**Claude Models on Google Cloud (Google managed)?** The profiles come from an organization elsewhere, usually on the Claude API. Before a Google Cloud project sends IDs, link it to that organization, and then report the linked projects to your Anthropic account team.

**Google managed or Amazon Bedrock, and considering Claude Platform on AWS as the home?** Both platforms allow it as an alternative to a Claude API organization. Weigh one cost: a restriction or ban is not always reported in the enforcement fields of profiles on Claude Platform on AWS.

**Microsoft Foundry, hosted on Anthropic?** Use an organization on the Claude API, as `/v1/user_profiles` endpoints are unavailable on Foundry. A link is required, and it goes through your Anthropic account team. Give them the Foundry resource's Azure tenant ID plus the ID of the organization creating the profiles, and hold off until they confirm.